**Q: My main agent's system prompt has pages of database migration rules that matter for maybe one task in twenty. Where should that go in a Claude Agent SDK app?**

Move it into a subagent. In the Claude Agent SDK, a subagent is a separate agent instance spawned by the main agent, and each one can have its own tailored system prompt carrying specific expertise, best practices and constraints.

A `database-migration` subagent is a good fit for your case. Its prompt can hold detailed knowledge about SQL best practices, rollback strategies and data integrity checks. In the main agent's instructions that material would be unnecessary noise. You supply the text through the `prompt` field of the subagent's definition, and the `description` field tells Claude when to use that subagent.